Why can one Claude Enterprise administrator put `read:analytics` on an Enterprise Admin API key while another can't? The answer is their role. Someone restricted to Compliance API scopes, such as `read:compliance_activities`, and to keys for their own organization is an organization owner, and that person has to bring other requests to the primary owner. The role with no restriction on which scopes it picks is the primary owner.